**Keeping Claude in Chrome tools while supplying your own browser guidance**

A host application that embeds Claude Code may want the Claude in Chrome browser tools without the built-in guidance about them, because it provides its own. From Claude Code v2.1.257, one switch drops both the system prompt's Chrome section and the bundled `/claude-in-chrome` skill while leaving the tools usable. The VS Code extension, from v2.1.314, responds to the same switch by also keeping Claude in Chrome instructions out of the messages in a session. That switch is the environment variable `CLAUDE_CODE_DISABLE_CFC_PROMPT`, set to `1`.

```json
{
  "env": {
    "CLAUDE_CODE_DISABLE_CFC_PROMPT": "1"
  }
}
```